For a university's admissions-FAQ agent, a developer is writing the on-call runbook. One entry is still blank: when should someone make the server stop receiving model answers in pieces?

Self-hosted Claude Managed Agents treats turning off streaming as a fallback for two problems with the model gateway, the service that carries model calls:

- **The gateway refuses streamed calls.** Every turn fails. Turn off streaming if the gateway can't be made to accept them.
- **The gateway buffers replies.** Only long replies fail. A reply held past `limits.stream_idle_timeout` (5 minutes by default) is retried until the turn fails, and each attempt might be billed. Turn off streaming if buffering can't be disabled.

Either way, raise gateway and proxy read timeouts to match `limits.model_call_timeout` (20 minutes by default). On another provider, remove settings such as `inference.model_fallback` that would stop the server from starting, then switch to `gateway`. Finally, set `inference.gateway.streaming` to `false` and apply it.